**Last-call message: two cache-safe positions**

The last-call message, which informs Claude that its next call in an agent loop is its final one, follows the placement rule used for an elapsed-time clock. It can be sent as a new message. In the in-message form, it goes at the end of each tool result from that turn. Neither position rewrites earlier content, so the cached prefix still matches. Review the target model's migration notes beforehand, because some models read harness text inside or straight after a tool result as a possible prompt injection.